**New to this. I have the key for our self-hosted Agent Proxy, and the pod is sitting in `ContainerCreating`. What's the safe way to get the key into the cluster?**

The pod stays in `ContainerCreating` until the key's Secret exists. Limit the pod's network access first, then run this command in your own terminal:

```bash
read -rs KEY && [ -n "$KEY" ] && printf '%s' "$KEY" | kubectl --context '<context>' -n '<namespace>' create secret generic '<secret>' --from-file=agent-proxy-key=/dev/stdin; unset KEY
```

It reads the key without echo and creates a new Secret containing nothing but the key. Fill in your cluster context, namespace, and Secret name; the example manifest expects a Secret called `agent-proxy-key` in the `agent-proxy` namespace. Avoid `kubectl apply` and `--from-literal` for this, since the first copies the value into an annotation by default and the second puts it on the command line.